**A greenhouse controller grows from one tool to three**

The first version of a greenhouse assistant called a single function that read soil moisture. Its developer, working with the Claude API, stored Claude's visible text and the tool call and discarded the rest of each response. She now plans to add a vent control and an irrigation valve, and she wonders whether the discarded parts only start to matter once several tools are involved.

They matter in both versions. An application that combines adaptive thinking with tool use has to pass the thinking blocks back correctly, whether there is one tool call or several. Thinking blocks are where Claude's reasoning can be read, so her storage code needs to keep them and return them. Anthropic's cookbook guide "Use thinking with tools" covers adaptive thinking with one or several tool calls and shows how to pass the blocks back.